`~~HRIS` is the placeholder that `/comp-analysis`, a skill in Anthropic's HR plugin, uses for a connected human resources information system. When that connector is connected, the skill has Claude pull current employee compensation data for band analysis. It also has Claude identify outliers and retention risks automatically. The HR plugin lives in the anthropics/knowledge-work-plugins repository on GitHub.